**Can a Cowork or Chat command touch an unattached folder?**

On Claude for Government, a file sitting in a folder the user never attached is out of reach for a shell command Claude runs in Cowork or Chat. Such commands are limited to attached folders, scratch space, and reference material that is read-only, for example skill and plugin directories. The boundary comes from the Claude Desktop virtual machine sandbox, which Code sessions do not run in.